**Three cases fixed, ten broken**

A prompt change can succeed on its target cases and still lower the overall score. On tau2-bench retail, with Claude Sonnet 5 at `low` effort, an instruction to hand off to a human only on request repaired all 3 targeted cases, yet 10 other cases began failing and the pass rate landed at 71.9%. The Claude API skill's `hillclimb` command, which runs the full set each round, rolled the edit back during Anthropic's first search.